**Coming from plain request-style calls, I expected to set the model and system prompt each time. In Claude Managed Agents, where do those settings actually live?**

On the agent. In Claude Managed Agents (under `client.beta()` in the Java SDK), the agent object holds the model, the system prompt and the tools, and a session must point at an agent that already exists. Creating the agent is therefore the required first step, done in Java with `client.beta().agents().create()`. Its `AgentCreateParams` builder has methods such as `.model(BetaManagedAgentsModel.of("claude-opus-5-6"))`, `.system(...)` and `.addTool(...)`.

Only afterwards can you start a session, passing `.agent(agent.id())`. One exception exists: the `agent_with_overrides` form of a session's `agent` field overrides those settings for that session only, and it still needs an existing agent.